"Can I hide everyone's home folders from this script but still let it see the folder I run it in?" A lab technician asks this about a data-cleaning script that a colleague sent him, because his working folder sits inside his own home directory.

In Anthropic Sandbox Runtime (srt), two arrays of paths handle this. `filesystem.denyRead` lists paths that cannot be read, and an empty array means full read access. `filesystem.allowRead` re-allows reading inside a denied region and takes precedence over `denyRead`, so a broad deny can have a narrow opening. On his Mac he writes:

```json
{
  "filesystem": {
    "denyRead": ["/Users"],
    "allowRead": ["."]
  }
}
```

All of `/Users` is denied, and the current directory is readable again. On the lab's Linux machine the matching setting is `"denyRead": ["/home"], "allowRead": ["."]`. Writes work the opposite way in srt: there the deny wins over the allow.